**How an LLM judge scores end-to-end RAG answers**

Retrieval augmented generation (RAG) lets Claude answer domain-specific questions from a knowledge base. The Claude Cookbook guide "Retrieval augmented generation", published July 2, 2024, measured end-to-end accuracy with a second model acting as judge. In the recorded run, Claude 3 Haiku wrote each Generated Answer, and Claude 3.5 Sonnet compared it with a reference called the Correct Answer. The judge's reply had two parts: its reasoning inside `<explanation>` tags, and a true or false verdict inside `<is_correct>` tags.

```
<content>
<explanation>The Generated Answer is correct. ...</explanation>
<is_correct>true</is_correct>
</content>
```

Claude 3.5 Sonnet graded on substance. An answer passed when it preserved the meaning of the reference, even if it was phrased differently or said more, provided that nothing conflicted with the reference and nothing critical was absent. One question concerned launch order. The reference said that Anthropic launched Claude.ai and the Claude iOS app in Europe in May 2024 and afterwards in Canada in June 2024. The generated answer added specific days that the reference lacked, and the judge still returned true because the sequence and the months matched.

Partial credit did not exist in this scheme. When an answer left out a critical part of the reference, for example one of two requested dates or one of two delta types, Claude 3.5 Sonnet returned false even though the remaining part was right. A statement that contradicted the reference also led to false. The guide warns that absolute results will differ when the evaluation is re-run on current models.